**Q: Someone on my team says that when a project has no settings file for our Claude Code plugin, the hook can simply exit 0 at the top. Is that a recognized approach?**

It is. The plugin-settings skill in the plugin-dev toolkit (anthropics/claude-plugins-official) calls this the quick-exit pattern: the hook tests for the settings file and exits when the plugin is not configured.

```bash
if [[ ! -f ".claude/my-plugin.local.md" ]]; then
  exit 0  # Not configured
fi
```

In this snippet `my-plugin` stands for your plugin's name, so change the path to match. The skill's workflow for adding settings describes the quick-exit pattern as two checks: whether the file exists, and the `enabled` field inside it. Its hook example also exits with `exit 0` when `enabled` is not `true`.